**Five ways to manage a federation issuer on the Claude platform**

An organization that needs to add a federation issuer, see all of its issuers, look up one of them, change one or archive one has a separate operation for each task. These five operations make up the federation issuers part of the Claude platform's beta organization API, where they are named Create, List, Get, Update and Archive Federation Issuer. Their paths all begin with `/v1/organizations/federation_issuers`.

```
POST /v1/organizations/federation_issuers
GET  /v1/organizations/federation_issuers
GET  /v1/organizations/federation_issuers/{federation_issuer_id}
POST /v1/organizations/federation_issuers/{federation_issuer_id}
POST /v1/organizations/federation_issuers/{federation_issuer_id}/archive
```